During a live auction, a bidding assistant needs a note about the current lot that lasts for one turn. Its developer packs a tool removal, an effort setting and a cache breakpoint into the same note, and the Messages API rejects it.

A one-turn note is a turn-scoped system message, marked `clear_at: "next_user_message"`. It requires the beta header `mid-conversation-system-clear-at-2026-08-21` in `anthropic-beta` and a model that supports mid-conversation system messages. It is text-only:

```json
{"role": "system", "content": "Lot 14 is open.", "clear_at": "next_user_message"}
```

It can't carry `tool_addition`, `tool_removal`, `output_config` or `cache_control`. One of the resulting errors reads `a turn-scoped system message supports text blocks only (clear_at: 'next_user_message')`. Tool changes (in beta) and `output_config` go in a separate `role: "system"` message without `clear_at`. The cache breakpoint goes on the last block of the preceding user turn.